`config/detekt/detekt.yml` is the detekt configuration file in which a new rule from `anthropic-java-detekt-rules` is enabled for the Anthropic SDK for Java. The rule is listed under the `anthropic:` key, together with any `excludes` it needs. Editing this file is the fourth of five steps for adding a custom rule in the anthropics/anthropic-sdk-java repository, coming just before the test is written.